Anthropic's guide "Scaling agentic coding across your organization" recommends that a Claude Code rollout begin with a pilot group of 20-50 developers. The people chosen should already be comfortable with AI-assisted tools. The guide calls this first step starting with power users, and it says these developers are more than early adopters: the organization should regard them as its future agentic coding champions.